Adding a second, separate resume routine is redundant if hand-written Claude API loop code already appends a paused response to `messages` and sends the request again. What such code can lack is a limit. Server-side tools like web search and code execution can pause a turn repeatedly, and an uncapped loop could keep resending without end. Count the resumes and give up after a fixed number, such as 5, even when the handling of `stop_reason: "pause_turn"` is built into the main manual loop.